After adding a link address for alert emails, the developer of a grocery-delivery assistant finds that her agent server no longer comes up. She runs self-hosted Claude Managed Agents and had appended a fresh block to the end of the settings file without checking what was above it.

The file already contained a `console` section, and her edit created a second one. A self-hosted Claude Managed Agents server refuses to start when its settings file has two `console` sections. The repair is to delete the duplicate and add this line inside the section that was already there:

```yaml
  url: https://cma.example.com
```

That value is `console.url`, the address that risk detection emails link to. She should also confirm that she edited the right file: a stack that uses the quickstart's mock sign-in provider keeps its settings in `compose.config.oidc.yaml`.